**The `{service}-mcp-server` naming convention**

`{service}-mcp-server` is the naming pattern that Anthropic's mcp-builder skill prescribes in its Node/TypeScript guide for v2 of the Model Context Protocol (MCP) TypeScript SDK. It applies to both the package and the server. The name is written in lowercase, uses hyphens and contains no version numbers. The guide's two examples are `github-mcp-server` and `jira-mcp-server`.